When its primary model is busy, a chess-coaching service passes the ongoing lesson to whichever model is next on a fallback list. The primary is Claude Fable 5.1. After a handoff to a Claude Opus model, the reasoning from earlier moves no longer carries into the lesson.

Claude Fable 5.1 binds thinking blocks, the reasoning it leaves in the conversation, to the model that produced them. Only three other models can read them: Claude Mythos 5.1, Claude Fable 5.2 and Claude Mythos 5.2. Every other model drops them, Claude Fable 5 included.

To keep the reasoning across a handoff, the developer puts `claude-fable-5-2` first on the fallback list. The two Mythos models also qualify, but only verified organizations can use them. Other entries may stay on the list if losing the earlier thinking is acceptable.